A developer running a chemistry tutoring bot copies an old request template, changes only the model name to a current Claude model, and launches the eval. Every call fails before producing an answer. The template still carries a setting, written long ago, that caps how many tokens the model may spend reasoning.

That setting is the first suspect. In a measured Claude migration, a deliberately planted legacy thinking configuration, a dated budget-tokens shape, was rejected outright. The rejection happened at the field level on every current model, and probes verified it. No comparison could run until the configuration was re-authored.

Trying a different current model would not have helped in that case. The tutoring developer should check the thinking configuration and all other request parameters against the current Claude API surface, rewrite the outdated ones, and then start measuring cost and quality.